Greg, a regional director, has hundreds of employee rows and a leadership meeting tomorrow. He wants a cross-tabulated summary and a picture of it, but he has never learned Excel's menus for building either.

Claude for Excel, the spreadsheet sidebar available on all paid plans, builds pivot tables and charts from a plain-language description, and it also reports what stands out in the result. For a headcount workbook, Greg can type:

```
Create a pivot table showing headcount by department and level, then add a stacked bar chart to visualize it.
```

Claude creates the pivot table from the headcount data and adds the stacked bar chart. It then surfaces insights, such as which job level has the most people and where those people are concentrated, so Greg has talking points along with the visual.